**My EFS user profile was created without errors. Is the customer good to go?**

A successful create doesn't mean the profile is ready. Before you send an end customer's Enterprise Frontier Safeguards (EFS, beta) requests to Claude Models on Google Cloud (Google managed), retrieve their user profile and look at `programs.efs.status`. The C# and Go SDKs spell it `Programs.Efs.Status`. In Python:

```python
import anthropic

profile_id = "uprof_011CZkZCu8hGbp5mYRQgUmz9"

client = anthropic.Anthropic()

profile = client.user_profiles.retrieve(profile_id)

print(profile.programs)
```

The profile ID starts with `uprof_`. Send requests only when the status is `active`. A status of `pending` means you should check again later. A status of `rejected` means that end customer can't use EFS.